After a `503` with `registration_pending`, a ferry operator's developer uploaded the timetable plugin's files a second time, as the recovery requires. His script has no branch yet for whatever that second upload returns.

In the Claude Platform Plugins API, this error means that the files were stored but the version's skills were not fully registered with claude.ai. The second upload can lead to three branches:

1. **It succeeds.** Continue with the version in the new response.
2. **It returns `registration_pending` with `x-should-retry: true`.** The server treats the failure as temporary. Wait for the time in `retry-after` and upload the same files again. Every upload stores one more version, so the script needs a limit of its own.
3. **It returns `registration_pending` with `x-should-retry: false`.** Stop, and contact support with the `request_id`.